**Troubleshooting: running the Claude Cookbook notebook "Claude RAG agents with LangChain v1"**

These entries apply to the Python notebook published on March 14, 2024, which builds a retrieval-augmented generation (RAG) agent on Claude.

**A warning says the secret `HF_TOKEN` does not exist.** It can appear in Google Colab when this cell runs:

```python
from datasets import load_dataset
dataset = load_dataset("jamescalam/ai-arxiv2-chunks", split="train[:20000]")
```

The load still completes and returns the first 20,000 training rows. A Hugging Face token is recommended, yet it is optional for accessing public models or datasets. To authenticate, create a token in your Hugging Face settings, set it as a Colab secret and restart the session.

**You are unsure which keys are really required.** Three are: one for Claude in `ANTHROPIC_API_KEY`, one for Voyage AI in `VOYAGE_API_KEY` and one for Pinecone in `PINECONE_API_KEY`. Check that none still holds a placeholder such as `"<YOUR_VOYAGE_API_KEY>"`.

**You want to match the environment that the notebook used.** `!python --version` printed Python 3.10.12, and the install line was:

```
%pip install -qU langchain==0.1.11 langchain-core==0.1.30 langchain-community==0.0.27 langchain-anthropic==0.1.4 langchainhub==0.1.15 anthropic==0.19.1 voyageai==0.2.1 pinecone-client==3.1.0 datasets==2.16.1
```

**The agent code looks unlike LangChain code you already know.** If your experience comes from versions 0.0.3xx, expect differences. The notebook targets 0.1.x, which it calls LangChain v1, and it noted that the preferred patterns had changed in many areas, agents among them. Developers were encouraged to work nearer to the agent logic, with many abstractions still in place. Some early confusion can come with that, although initializing and using agents was described as generally clearer than before.